**Finding the per-member view in Analytics**

Dolores has just become an organization owner for a county agency, and a colleague mentioned a screen where usage can be sliced by person. She opened the **Analytics** page in the Claude government organization admin portal and wasn't sure where to look.

The screen she wants is the **Breakdown** tab. It sits right next to the **Overview** tab on the **Analytics** page, which she reaches through **Usage > Analytics**. **Breakdown** shows usage and estimated spend by member, product, or model for the days she picks.

Dolores should note that the **Breakdown** tab is in beta. It also works differently from its neighbor: **Breakdown** counts days in UTC and its figures run one to two hours behind, while **Overview** shows times in her browser's time zone.